**So I'm pulling a Wikipedia article in Python to have Claude summarize it, and `requests.get` keeps coming back 403 before I even get to the Claude part. What am I missing?**

Check your `User-Agent` header, the HTTP header that identifies the client making the request. Wikimedia asks clients to send an identifying one, and it refuses the default python-requests value with a 403 status.

The Claude Cookbook recipe for summarizing web pages with Claude Haiku handles this by passing its own header:

```python
import requests

url = "https://en.wikipedia.org/wiki/96th_Academy_Awards"
headers = {
    "User-Agent": "claude-cookbook-example/1.0 (https://github.com/anthropics/claude-cookbooks)"
}
response = requests.get(url, headers=headers, timeout=30)
```

The recipe then confirms that `response.status_code == 200` before it uses `response.text` in the prompt for the Claude API.